Zero data retention rules out `claude-fable-5`: the model is not available under that setting. For this reason, an organization with 30-day data retention is listed as a prerequisite for running the Claude Managed Agents × CopilotKit finance assistant, the personal finance chat quickstart published in the anthropics/claude-quickstarts repository on GitHub.